Support tickets pile up for a developer at a shipping line whose internal portal publishes Claude add-ons. Users see only a status number and want to know what to change.

For `POST /v1/organizations/plugins` in the Plugins API (Claude Enterprise organizations only), four codes map to clear hints:

- `400` means the upload breaks the upload requirements, or the target marketplace is synchronized from Git or already holds 1,000 plugins. For the marketplace cases, upload to another `manual` marketplace, or change the repository instead.
- `413` means the request body exceeds 200 MB.
- `403` means `marketplace_id` points to a member's personal marketplace.
- `404` means `marketplace_id` is not a marketplace of the organization. The correct ID comes from `GET /v1/organizations/plugin_marketplaces`.

Since `400` has several causes, the portal's hint should mention both the files and the chosen marketplace.